`.enabled(true)` on a web tool's config builder gives a Claude Managed Agents (beta) agent that web tool in the Java SDK. It replaces `.enabled(false)` on `BetaManagedAgentsWebFetchToolConfigParams.builder()` or `BetaManagedAgentsWebSearchToolConfigParams.builder()`, and the built config joins the toolset through `.addConfig(...)`:

```java
.addConfig(BetaManagedAgentsWebFetchToolConfigParams.builder().enabled(true).build())
```

Use it only when the job as described needs the web. In every other case, including general-purpose and open-ended jobs, `web_fetch` and `web_search` both stay off.